An engineering lead reviewing a junior colleague's local copy of Anthropic's email-agent demo asks what habits the agent is supposed to follow when it delegates mail tasks. The guide `email-agent/agent/CLAUDE.MD`, in the repository anthropics/claude-agent-sdk-demos, ends with three best practices for working with subagents, the specialized helper agents.

First, choose the right agent, because each agent is optimized for specific tasks. Second, provide context by giving agents clear instructions about what is being looked for. Third, format output properly, using markdown and email ID references for clarity. An email ID reference is the `[email:MESSAGE_ID]` format, which is clickable in the demo's UI. The lead can check the colleague's edits against these three points: whether the task goes to a suitable agent, whether the handoff states the search target clearly, and whether results carry markdown and references.